An unsupported stream type in Zoom RTMS is reported with a status code from 9 to 13, and the number identifies the stream. Audio is 9, video is 10, screen share (called deskshare in the code's name) is 11, transcript is 12 and chat is 13. An invalid media type value has the separate code 14. In the `RTMS_STATUS_CODE` enum documented by the Zoom plugin for Claude, code 9 is `STATUS_MEDIA_TYPE_AUDIO_NOT_SUPPORT` and code 14 is `STATUS_MEDIA_TYPE_INVALID_VALUE`.